A first payroll run has no history, which leaves a gap: checks that depend on a baseline, schedule or stated policy have nothing to compare against. A forgotten clock-out could then be paid as a 19-hour shift, as in the sample flag for Marcus working Tuesday from 5:10 AM to 12:20 AM. The gap is closed by a rule that questions any one shift longer than 12 hours, a length considered worth a sentence even when real. It is one of the anomaly rules of payroll-prep in Anthropic's Small Business plugin.